A Go tool handler under the Claude SDK's beta tool runner takes a context and a typed value, and it accesses that value's fields by name, as in `input.Query`:

```go
func(ctx context.Context, input SearchDocumentsInput) (anthropic.BetaToolResultBlockParamContentUnion, error)
```

The user's first question, which sets the conversation going, is placed in `BetaMessageNewParams.Messages`, a slice of type `[]anthropic.BetaMessageParam`. Its text block and user message are nested constructors:

```go
anthropic.NewBetaUserMessage(anthropic.NewBetaTextBlock(
	"Search for information about the climate of San Francisco",
))
```